"Triage all projects" is a Claude Security setting that builds on "View all projects", the setting for opening every project in a workspace. It controls whether members who have "View all projects" may also triage findings in every project in their workspace, except archived projects. The Claude Compliance API reports changes to it through `GET /v1/compliance/activities`, in the `updates` array of a `ClaudeOrganizationSettingsUpdated` activity.

```json
{
  "type": "claude_security_triage_all_projects_enabled",
  "current_value": true,
  "previous_value": false
}
```